The Google Analytics by Markifact plugin in the Claude marketplace is made up of three parts. The first is a connector named Markifact, which connects to api.markifact.com. The other two are skills, one called getting-started and one called google-analytics. These components make up the plugin that reports on and configures Google Analytics in Claude.